You can stop the agent, but you can't message it: the API returns a 400 for `user.message`, and your answer to a call might be refused in the same way. In Claude Managed Agents (beta), that pattern on a session with async tools matches a workspace that doesn't allow the session's inference geography. The error clears once that geography is allowed again, and until then the interrupt stays available.